The minimal starting point for managing local Model Context Protocol (MCP) servers in an organization has two pieces: an inventory of client configurations across the fleet and a short allowlist of approved servers. It is meant for IT, security or platform administrators who are unsure where to begin. Anything that falls outside both pieces is handled the way the organization handles any other unapproved software.